**Q: Contract ends. What happens to the personal data, per Anthropic's compliance-check skill?**

The processor deletes or returns all of it, and the controller chooses which. That is the item verified by the Data Processing Agreement (DPA) checklist in the compliance-check skill of Anthropic's legal plugin. The processor must also delete existing copies, unless legal retention is required.

Timing is handled separately. The skill lists an unspecified data deletion timeline as a common DPA issue, since data could then be retained indefinitely. Its standard position in that case is to require deletion within 30-90 days of termination. The skill describes itself as assistance for legal workflows rather than legal advice, and it says that qualified legal professionals should review compliance assessments.